**Claude gave me a comparison of two studies from Benchling and I've reviewed it. Next I need a report for our regulatory submission. Do I have to start over?**

Stay in the same conversation. After you have reviewed the study comparison that Claude built from your Benchling data, you can ask for regulatory documentation as a follow-up:

```
From these results, generate a Study Report that I can include in my regulatory submission.
```

The phrase "from these results" points Claude to the comparison it already produced, and Claude uses it to create a polished report. Review the comparison before you send this request, since the Study Report is generated from those results.